**Q: I work in marketing, and I'm assuming Anthropic's marketing-claims-review skill exists to drain all the excitement out of my copy. Fair?**

That is not its stated purpose. The marketing-claims-review skill, part of the product-legal plugin in Anthropic's claude-for-legal repository, describes the tension this way: "Marketing wants to say the product is the best. Legal needs it to be true, or at least not provably false." Its job is to find the claims that could draw a demand letter from a competitor or an inquiry from a regulator. Once it finds them, it is meant to suggest how to keep the energy of the copy while fixing the legal exposure.